**Q: I'm wary of a single CI job holding both an API key and write access. Does the PR review crew in claude-quickstarts put them together?**

It keeps them apart. In the pull request review crew's `review.yml`, the crew job holds the model key with a read-only token. A separate write job runs after it with the write token and no model key, and it runs none of the pull request's code. The write job records the mark (the check run that says which head was reviewed) and updates the crew's one comment. With `offer_fixes` on, it also offers the fixes, either as suggested changes or as one stacked pull request. In enforce mode it asks for reviewers and sets the check `review-crew / people`.